**Q: We run an OpenTelemetry collector already. How does pointing Cowork and Claude Code at it differ from using Anthropic's Compliance API?**

The difference is streaming versus retrieval. Cowork's OpenTelemetry logging and Claude Code monitoring send per-event telemetry to a collector that you run, as activity occurs. That telemetry includes token, cost, and host metadata. With the Compliance API, you make a request and Anthropic returns retained per-session transcripts. It works with your existing Compliance Access Key, and its session endpoints serve Claude Enterprise data only. Choose OpenTelemetry for a live stream of events with that metadata, and call the Compliance API when you want the transcript of a session.